**Porting my agent to Claude Managed Agents. Where does my loop code go now?**

*Today my Python service sends a request to Claude, runs tools, sends results and repeats. I assume I keep all that and point it at a session.*

That repeating cycle is the agent loop, and in Managed Agents the session itself runs it. Your code keeps a narrower job: executing your own tools when the session makes a custom tool call. The Python, TypeScript and Go SDKs provide a session tool runner for that job. It runs your tools for the session's custom tool calls and does not drive the loop. Tool runner support for Managed Agents is in beta for all models, on the Claude API and Claude Platform on AWS.